**How widespread training fingerprints are**

Sycophancy, verbosity, over-caution and loose confidence calibration show up in every AI model, according to Claude Academy's course on AI capabilities and limitations. The course calls them fingerprints, the marks left by the human judgments used in fine-tuning. Given that they are present everywhere, the question it puts to users is a practical one: whether they can see these tendencies at the moment they affect work the user actually cares about.